A team is moving a large web application to a new framework. A developer has been hand-writing a script to inventory the files, convert them in parallel, and merge the results into a report, and the script needs rewriting for every repository.

Dynamic workflows in Claude Managed Agents (beta) move that job to the agent. The agent writes a workflow: a program that runs many agents in phases and combines their results. The server executes it in the background as one workflow run, which the developer can follow. The workflow gets its agents either by defining them or by picking them from a list the developer gives.

Workflows are enabled by default with this block in the agent's definition:

```json
{
  "multiagent": { "type": "multiagent_20261001" }
}
```

This type is not available on Amazon Bedrock. Each agent in the run uses tokens, so a session budget is worth setting.